# Worked Example: Routing an MCP and REST Prompt in the Zoom Plugin

This trace follows one prompt through the example router for the `zoom-general` skill, part of the partner-built Zoom plugin in Anthropic's knowledge-work-plugins repository.

```ts
routeComplexQuery('Use the Zoom MCP server and the REST API to list users');
```

**Signals.** `detectSignals` lowercases the text and checks it by substring, through its `hasAny` helper, against keyword lists for 19 boolean signals. The `mcp` signal responds to phrases such as "zoom mcp", "mcp server", "tools/list", "tools/call" or "semantic meeting search", so it fires. `restApi` fires on "rest api" and "list users". Nothing else matches.

**Primary skill.** No meeting or video SDK signal is set, so the router walks its fixed order: `virtual-agent`, `contact-center`, `zoom-apps-sdk`, `zoom-rtms`, `zoom-team-chat`, `phone`, `zoom-cobrowse-sdk`, `zoom-ui-toolkit`, `probe-sdk`, `zoom-websockets`, `zoom-webhooks`, `zoom-mcp/whiteboard`, `zoom-mcp`, `zoom-rest-api`, `zoom-oauth`, with `zoom-general` as the fallback. MCP comes before REST, so `zoom-mcp` wins.

**Chain.** `buildChain` gathers supporting skills in a `Set`. It adds `zoom-oauth`, as it does for any OAuth, REST API, MCP, webhooks, websockets, phone, team chat or virtual agent signal. MCP and REST together add both `zoom-rest-api` and `zoom-mcp`. The primary is then deleted to avoid redundancy, leaving `zoom-oauth` and `zoom-rest-api`. A mention of Rivet would also have added `rivet-sdk`, the optional server framework.

**Confidence.** Two true signals score 0.78, the value for two or three. One signal would give 0.65, none 0.5, and four or more 0.9.

**Clarification.** The MCP and REST pairing puts a question in `needsClarification`: "Do you want deterministic REST API automation, AI-agent MCP tooling, or a hybrid of both?"